# Writing a Question for AskUserQuestion

AskUserQuestion is the tool that a Claude Code slash command uses to put choices in front of a user while it runs. The command-development skill, part of the plugin-dev plugin in anthropics/claude-plugins-official, explains how to word these questions in its interactive-commands reference. A question has its full text, a short label called the header, and a list of options. Every option pairs a label with a description.

The reference teaches by contrast. Its model question reads:

```markdown
Question: "Which database should we use for this project?"
Header: "Database"
Options:
  - PostgreSQL (Relational, ACID compliant, best for complex queries)
  - MongoDB (Document store, flexible schema, best for rapid iteration)
  - Redis (In-memory, fast, best for caching and sessions)
```

The poor version fails in three places. "Database?" is too vague as a question, "DB" is an unclear abbreviation for a header, and an option named "Option 1" describes nothing.

Three recommendations govern the options. Labels should run from 1 to 5 words, be specific and descriptive, and avoid jargon that arrives without context. Descriptions should take 1 to 2 sentences to say what the option means and to mention its key benefits or trade-offs, so that the user can make an informed decision. The number of options should be 2 to 4 per question, with related options grouped so that the user is not overwhelmed by choices.

An author does not need to add an entry for answers outside the list, because an "Other" option is provided automatically. The database question fits these limits: it has three options, each label is a single word, and each description says what the database is best for.